The Start tier is the usage tier that a new organization on Claude Platform on AWS is placed on. Rate limits for the organization are managed by Anthropic directly, and AWS quota systems play no part in them. Ramp limits apply to Claude Platform on AWS too: they put a ceiling on how quickly an organization's token usage on a model can increase.